**Q: Just confirming my recollection: at the time of Anthropic's August 7, 2026 announcement, Enterprise and API users of Claude Code still had to turn auto mode on themselves?**

Correct. As of August 7, 2026, auto mode remained opt-in for Enterprise users and for users who access Claude Code via the Claude API. Auto mode is the permission mode that routes each tool call through a classifier in place of approval prompts. Anthropic said on that date that it planned to make auto mode the default for those users in the coming month, and that it would notify Enterprise admins before doing so. It added that Enterprise admins could, in the meantime, make auto mode the default through managed settings.